A programmer at a bookkeeping firm is wiring an internal dashboard to QuickBooks. Sign-in keeps failing because the address that users are sent back to does not match the one registered for his app, and he also needs to check the app's settings.

The Intuit Developer plugin in the Claude marketplace includes a component for this kind of problem, `build-quickbooks-app`. Its listing describes it as the way to build or integrate QuickBooks through the Intuit Developer Platform. Redirect URI registration or mismatch is one of its listed uses, and the redirect URI is the return address giving him trouble. The other listed uses include reading, creating, updating and confirming workspaces and apps, and dealing with credentials and `properties_id`. Both his mismatch and his settings check therefore fall under `build-quickbooks-app`, which he gets by choosing "Add to Claude" on the Intuit Developer plugin page.